**Code review: an Okta federation rule that matches too much**

The change under review adds a federation rule for Workload Identity Federation (WIF) on the Claude API. A federation rule decides which Okta JWTs may be exchanged for an Anthropic access token. The author plans to share it between a pipeline app and a reporting app, and proposes this `match` block:

```json
"match": {
  "audience": "https://api.anthropic.com"
}
```

**Blocking: `subject_prefix` is missing.** Every service app under one Okta authorization server has the same issuer. With no `subject_prefix`, this rule accepts all of them, so any team that can register a service app on that server could get a federated Anthropic token.

**Requested: pin the Client ID.** For a `client_credentials` service app, Okta sets the `sub` claim to the app's Client ID. Put the complete Client ID in `subject_prefix` and do not append `*`.

**Approved: the audience.** Keep this line. It equals the value set on the authorization server, and it makes Anthropic refuse tokens minted for another audience.

**Requested: split the rule.** Each Okta service app should have a federation rule of its own. The revised rule below covers the pipeline app alone, and the reporting app gets a second rule with its own Client ID.

```json
{
  "name": "okta-pipeline",
  "issuer_id": "fdis_...",
  "match": {
    "subject_prefix": "0oa1b2c3d4e5f6g7h8i9",
    "audience": "https://api.anthropic.com"
  },
  "target": { "type": "service_account", "service_account_id": "svac_..." },
  "workspace_id": "wrkspc_...",
  "oauth_scope": "workspace:developer",
  "token_lifetime_seconds": 600
}
```

**Optional: finer scoping.** If the Client ID proves too coarse, define custom claims in the authorization server's **Claims** tab. The rule can then match them through its `claims` map or through a Common Expression Language (CEL) `condition`.